Before signing off, the tech lead of a podcast-production tool wants a list of downsides. Her team proposes letting its Claude Managed Agents assistant chat with producers while slow jobs, such as audio cleanup, are still running.

The feature that allows this is async tools, which a session gets by being created with `async_tools={"type": "enabled"}`. Three trade-offs belong on her list:

- **Client behavior:** async tools change how the client must answer tool calls. It responds when each call's event arrives instead of waiting for the session to go idle.
- **Approvals:** a call that waits for a person's approval holds only that call. If "publish episode" needs a producer's consent, the agent isn't held and can carry on with other work.
- **Cost:** async tools can add runtime and token cost.

If producers need everything to stop while they decide, the setting should stay off.